The logs of a public library's book-recommendation assistant show a response body with the type `overloaded_error`, yet the Ruby branch that asks patrons to try later never ran. That response had HTTP status 503. The Claude API SDKs choose an error class from the HTTP status and the error code, not from the body's `error.type` field. Ruby's `OverloadedError`, like `OverloadedException` in Java and PHP, matches 529 only, so a 503 marked `overloaded_error` is treated as a general 5xx. To cover both cases in Ruby, rescue `InternalServerError`, which handles every 5xx, and read `type`, which is a symbol:

```ruby
rescue Anthropic::Errors::InternalServerError => e
  if e.type == :overloaded_error
    # overloaded, whether the status was 503 or 529
  end
```